**Q: A teammate says moving to `anthropic` Python SDK 1.x means rewriting all the code that handles HTTP responses from the SDK, since the HTTP library changed. Is it that bad?**

The library swap is much narrower than that. HTTP objects coming out of SDK 1.x are `httpx2` types with the same attributes as their `httpx` predecessors. This change affects only `isinstance` checks and annotations that name `httpx.Response`, `httpx.Request`, `httpx.Headers` or `httpx.URL`. Switch those to the `httpx2` equivalents:

```python
import httpx2

# was: def is_http_response(obj: httpx.Response)
def is_http_response(obj: httpx2.Response) -> bool:
    return isinstance(obj, httpx2.Response)
```

Search your SDK-facing code for those four names. The changes to `.with_raw_response` in 1.x, such as `.text` becoming `.text()`, are a separate matter and need their own edits.